**How to give each Managed Agents specialist the right tools (Python SDK, beta)**

In a Claude Managed Agents multiagent session, each delegated agent uses the tools from its own config. The built-in toolset, `agent_toolset_20260401`, can be trimmed in two directions: `default_config` sets the baseline and `configs` lists the exceptions.

*For an agent that must only read*, such as a code reviewer, build an allow-list. Turn everything off, then switch on the three reading tools:

```python
reviewer_tools = [{"type": "agent_toolset_20260401",
    "default_config": {"enabled": False, "permission_policy": {"type": "auto"}},
    "configs": [{"name": n, "enabled": True} for n in ("read", "glob", "grep")]}]
```

*For an agent that writes files and runs commands but needs no web*, such as a test writer, build a deny-list. Leave everything on and remove the two web tools:

```python
test_writer_tools = [{"type": "agent_toolset_20260401",
    "default_config": {"enabled": True, "permission_policy": {"type": "auto"}},
    "configs": [{"name": n, "enabled": False} for n in ("web_fetch", "web_search")]}]
```

Pass either list as `tools=` to `client.beta.agents.create`.

Then write a `system` prompt that sets scope and report format. The reviewer should be told to examine only the files it is pointed at and to report each finding as file:line, the interleaving that triggers the bug, and a suggested fix, or to say plainly that it found none. The test writer has a broad toolset, so its prompt draws the boundary: it does not edit non-test code, and if the code under test looks wrong it reports that instead. Its report gives pass/fail, the relevant output, and the paths of the files it added.